**Briefing: Claude Whiteboards, Claude Sheets, and Claude Data**

On November 10, 2026, Anthropic released two new products in beta and moved a third to general availability. Claude Whiteboards, a shared board where a team brainstorms with Claude, and Claude Sheets, a spreadsheet that Claude builds and edits with the user, both launched in beta. Claude Dashboards became generally available under a new name, Claude Data. All three are available on all paid plans.

**Why Anthropic built them.** According to Anthropic, working with Claude on a project often meant moving the output into another tool or program, where Claude had no live access to follow progress and changes. Documents, boards, sheets, and dashboards can now stay in Claude, where a team keeps editing them together. When the work is ready, the outputs can be brought directly into tools from Anthropic's partners.

**A related change on the same day.** Also starting November 10, 2026, Claude's interactive connectors can open as full apps, either beside the conversation or in full screen. Users can work in tools like Adobe, Atlassian, Box, and Notion themselves, or ask Claude to make changes with them.

**What admins need to know.** The defaults depend on the plan:

- On Team plans, Whiteboards, Sheets, and Data are all on by default.
- On Enterprise plans, Whiteboards and Sheets are off by default.
- Claude Data on Enterprise plans was set to turn on by default on November 20, 2026.

An admin can change any of these settings at any time in Organization settings > Artifacts.